**Where `onFailure` has no effect in Claude Code**

`onFailure`, the Claude Code hook field that can block an action when a hook fails (v2.1.295 or later), does nothing on `Stop`, `SubagentStop`, `TaskCompleted`, and `TeammateIdle` hooks. Exit code 2 on those four events sends Claude back to keep working, and Claude can't repair a hook that won't run. The field likewise has no effect on background command hooks, meaning command hooks that set `async` or `asyncRewake`.